Thirty days before its environment secret expires, Claude Code's self-hosted runner begins logging a warning each day, and a metric gives the expiry time. Both arrived in version 2.1.346. If git has no credentials and a session therefore can't start, a new log line explains what to do. The time that sessions spent waiting for a runner appears in each runner's `/metrics` as `claude_code_self_hosted_runner_session_queue_wait_seconds`.